**Worked example: a report export during a Claude Code session**

This sequence follows one session using MCP tasks, the Claude Code feature announced in public beta on Nov 6, 2026. It assumes the session is in the Claude Code terminal and uses a remote MCP server that supports tasks and is connected on protocol revision 2026-07-28. A task here means a tool call that the server runs as a task.

1. A developer asks Claude to export a report through the MCP server and also to edit `refunds.js`.
2. The server runs the export call as a task. Claude Code shifts it into the background at once.
3. Claude edits `refunds.js` while the export runs. A long server job of this kind, whether an export or a build, does not block the session anymore.
4. Partway through, the developer opens `/tasks` and sees the export. It could be stopped from that same place.
5. If the developer stays, the export finishes and its result comes back to Claude.

Suppose instead that the developer exits Claude Code after step 4. Since the server is remote, the export goes on running after the exit. When the developer later resumes that same session, Claude Code picks the task up again.